**Q: Comparing two Access Transparency events side by side, one has more keys than the other. Which keys come and go, and why?**

Three fields of an `anthropic_access` event, the Compliance API Activity Feed record of Anthropic personnel viewing your covered content, depend on a condition:

- `workspace_uuid` is present when the access was scoped to a workspace and absent otherwise.
- `transparency_log_leaf_index` is present when the event has a leaf (an entry) in your organization's transparency log, a beta feature that keeps an append-only, signed record of events. It's absent otherwise.
- `user_profile_id`, a tagged ID in the form `uprof_...`, is present only when the content was created under a user profile.

Mark all three as optional when you parse events.